**Odd thing in our logs: paragraphs from an uploaded PDF showed up at our Inference hooks server. File content sending is definitely off. Bug?**

This is expected. **Send file content** controls only what goes into file frames, the requests that the beta file checks send for uploads. Those paragraphs most likely came in a prompt frame. While **Check prompts and tool calls** is on, and it is on by default, Anthropic sends prompt frames to your AI security server as well. Once your server has allowed a file, a prompt frame can hold text extracted from it, whatever **Send file content** is set to. So in a Claude Enterprise organization with default Inference hooks settings, an allowed file's text can still reach your server.